Rampify is a plugin listed in the Claude marketplace for SEO (search engine optimization) and AI search visibility. Its listing names four offerings: site audits, keyword research, Search Console insights, and fix-ready specs for a codebase. The plugin brings a content marketing workflow into Claude and covers both Google search and AI search. Rampify describes it as suited especially to sites that are built in code rather than managed by a CMS (content management system).